**`SessionStart`, `SubagentStart`, `PostModelSwitch`: context-only events**

`SessionStart`, `SubagentStart`, and `PostModelSwitch` are context-only hook events in Claude Code. A hook on any of them can add context for Claude by returning `hookSpecificOutput.additionalContext`, but it has no blocking or decision control. `SessionStart` accepts four further fields: `initialUserMessage`, `watchPaths`, `sessionTitle`, and `reloadSkills`.